A server can learn Claude's OAuth client details by reading a Client ID Metadata Document hosted by Anthropic, which leaves no setup for the person adding the custom connector. The one requirement is that the server supports this approach. It is the recommended way for Claude to identify itself to a remote MCP server's authorization server, and the **Add custom connector** dialog labels it either **Use Claude's published identity** or **Claude's OAuth client (CIMD)**.